**Carrying commits across a release and resume**

Committed work in a Claude Code self-hosted environment (Team and Enterprise plans, public beta) can survive a resume if the runner pushes the session's outcome branches ahead of release. That push is best effort. It also carries a risk: the resuming runner fetches the branch with no check on who pushed it, so limit push access to `claude/*` refs on the source remote beforehand. Any runner lacking the setting resumes from the starting branch, which is why all of them need the flag, `--push-outcome-on-release`.